The `anthropic-version` and `anthropic-beta` headers are treated differently by the Claude API's Get RBAC Group Claude Code Managed Settings endpoint, which reads an RBAC Group's Claude Code managed settings. `anthropic-version` is an optional string. `anthropic-beta` is mandatory and must carry `ce-claude-code-managed-settings-2026-10-06`; without it the response is `404`. The endpoint belongs to the Claude Code Managed Settings API, which is in beta and serves Claude Enterprise organizations only.